`refusal` as the final stop reason tells an app to throw away what it streamed. This applies to Claude API streams using server-side fallback, the beta feature (header `server-side-fallback-2026-07-01`) that retries a refused request on another model inside the same call. Turning the feature on does not rule out a refusal. When the stream ends with this value, no model answered, so any text that arrived must be discarded. The Python SDK exposes the value as `event.delta.stop_reason` on the `message_delta` event.